Fermenter schedules at a craft brewery are drafted by an agent on `claude-haiku-5-5`. It has a stronger model available for planning help, yet it often finishes a whole schedule without asking once. The developer hunts through the request parameters for a reminder setting.

The fix goes in the agent loop instead. With the advisor tool (beta on the Messages API, header `advisor-tool-2026-03-01`), a fast executor model consults a more capable advisor model mid-generation. For executors that consult too rarely, Anthropic describes a mid-conversation nudge, a prompting pattern that your own code implements. If the Haiku executor's first assistant turn has no advisor call, send a short reminder as an extra user message before its second turn. In Python:

```python
NUDGE_TURN = 2
NUDGE_TEXT = (
    "You have not consulted the advisor yet. If the task has a non-obvious "
    "design decision or a failure mode you haven't ruled out, call advisor "
    "now before committing to an approach."
)

# inside the loop, after appending tool results
if turn == NUDGE_TURN - 1 and not advisor_called:
    messages.append({"role": "user", "content": NUDGE_TEXT})
```

Don't nudge Opus executors, and measure when the first call normally happens before enabling it.